**Does Claude Tag remember things? I've been assuming whatever it learns in one Slack channel stays in that channel.**

It does remember, but your assumption is only partly right. Claude Tag's memory consists of notes, and Claude keeps notes for each channel. It also saves workspace notes from public channels, and those are read in every channel in the workspace. So if Claude saves something from a public channel as a workspace note, that note is available when someone tags `@Claude` in a different channel of the same workspace.